A concert-ticketing company's Claude agent looks up seat availability, writes bookings to a database and emails confirmations. Replaying last spring's requests as a test would send real emails, and those shows sold out long ago.

Both conditions that justify stubbing, replacing a tool with a stand-in during an eval, apply here. The first is real-world side effects, such as sending emails, writing to databases or deleting files. The second is dependence on live external state that has since changed. The team stubs the booking and email tools, and can optionally replay canned tool results for the seat lookup. Grading then shifts from the downstream effect to the model's tool calls and response text: whether it requested the right seats and told the customer the right thing. Outside those two conditions, real outcomes through the real entry point are preferred.